**Porting log: a Claude report generator moves from the Java SDK to the Python SDK**

*Day 1.* The generator calls Claude Opus 4.5 with extended thinking, no streaming, and `max_tokens` of 40,000. The Java version sent this without complaint. The Python port raised `ValueError`.

*Day 1, later.* The Claude API has no rule against a large `max_tokens` without streaming; the refusal belongs to the SDK. Python, TypeScript, Ruby, Rust and Go (where the field is `MaxTokens`) decline non-streaming requests above 21,333. TypeScript signals it with `AnthropicError`, Ruby with `ArgumentError`, and Go and Rust with an error. Java, C#, PHP and the CLI raise nothing for the models in the Claude models list and let the request run until its timeout, which explains the old behavior.

*Day 2.* Switched the Python call to streaming. The refusal is gone, and the stream can still be turned into one complete message, so downstream code is unchanged.

*Day 3.* The annual reports need more than about 32,000 tokens of thinking. Thinking makes responses take longer, and requests of that size can run into timeouts and connection limits, so these reports go to batch processing.

*Day 4.* A teammate asked whether batches also lift the output ceiling. Not for this model: Claude Opus 4.5, like Claude Haiku 4.5, stops at 64K output tokens, and the extended output batches beta isn't available for either. Claude Opus 5.6, Sonnet 5.6 and Mythos Preview reach 128K but lack that beta too.